**Having someone else modify or run a GPLv3 work on your behalf**

A licensee may want another party to modify a GPL-covered work exclusively for them, or to supply facilities for running it. Handing over copies solely for that purpose is allowed on two conditions. Material whose copyright the licensee does not control has to be conveyed in compliance with the license. The helpers have to work exclusively for the licensee, directed and controlled by them, under terms barring copies of the licensee's copyrighted material outside the relationship. This permission is in section 2 of the GNU General Public License v3.0, which Anthropic's anthropics/skills repository reproduces for FFmpeg 7.0.2.